# Code review: scope selection in an MCP client

The change under review chooses OAuth scopes in a Model Context Protocol (MCP) client on an HTTP transport, checked against MCP authorization version 2026-07-28. The "challenged" scopes come from the `scope` parameter of the server's `WWW-Authenticate` header. `scopes_supported` comes from the server's Protected Resource Metadata document. Both listings are pseudocode.

```text
# submitted
requested = challenged scopes that also appear in scopes_supported
if re-authorizing:
    requested = challenged scopes only
```

**The filter is a defect.** It assumes that a challenge is a subset of `scopes_supported`. Challenged scopes MAY match that field, be a subset or superset of it, or be a different collection that is neither, and clients MUST NOT assume any particular relationship. Filtering can also drop scopes that the current request requires. A client MUST treat the challenged scopes as authoritative for the current operation.

**Re-authorization loses access.** Asking for only the challenged scopes can give up permissions that other operations need. The client SHOULD request them alongside any previously granted scopes.

**The fallback is missing.** For the initial handshake, a client SHOULD prefer the `scope` from the 401 response. When none is provided, it uses everything in `scopes_supported`, and when that field is undefined it omits the `scope` parameter.

```text
# suggested
if re-authorizing:
    requested = challenged scopes + previously granted scopes
else if the 401 provided scope:
    requested = challenged scopes
else if scopes_supported is defined:
    requested = all of scopes_supported
else:
    omit the scope parameter
```